**Q: I'm new to the Claude Messages API. Where do I tell Claude about functions in my own app that it can call?**

Put them in the top-level `tools` parameter of the request. These are called client tools, because your code runs them when Claude asks for a call. Each definition includes three fields:

- `name` is the tool's name.
- `description` is detailed plain text covering what the tool does, when to use it, and how it behaves.
- `input_schema` is a JSON Schema object that defines the parameters the tool expects.

In the Python SDK, where `weather_tool` is a dictionary with those three fields, the request looks like this:

```python
import anthropic

response = anthropic.Anthropic().messages.create(
    model="claude-opus-5-6",
    max_tokens=1024,
    tools=[weather_tool],
    messages=[{"role": "user", "content": "What's the weather in Paris?"}],
)
```